A Claude Code mod, a plugin of JavaScript or TypeScript event handlers, is code that runs inside Claude Code with your permissions. After it loads, it can read and write files anywhere your user account can, start programs, and make network requests. It can also read your secrets: environment variables and settings files are open to it, including an API key you keep in either place. Install mods only from authors and marketplaces you trust.